A new hire on a hiking-route planner team is learning the codebase. The planner saves each walker's preferred distance and terrain from one conversation to the next, and he is writing himself flashcards about the Claude feature behind it. One card says that a single Covered Models caveat qualifies all of its data handling statuses.

That card needs fixing. The feature is Claude's memory tool, used through the Messages API to keep files that persist between sessions, and its two statuses read differently:

| Item | Status |
| --- | --- |
| HIPAA readiness | Eligible |
| Zero data retention (ZDR) | Eligible (restrictions apply to Covered Models) |

The restriction for models designated as Covered Models is attached to ZDR eligibility. The HIPAA status is listed simply as eligible, with no further details. Two separate cards would capture the memory tool's terms correctly.